**Per-attempt overrides in the `fallbacks` array**

Each entry in the Claude Messages API `fallbacks` array may override `max_tokens`, `thinking`, `output_config` and `speed`, and the override affects that attempt only. The array belongs to server-side fallback (beta header `server-side-fallback-2026-06-01`, Claude API and Claude Platform on AWS), which retries classifier-blocked Claude Fable 5 turns on Claude Opus 4.8.

```json
"fallbacks": [
  { "model": "claude-opus-4-8", "max_tokens": 8192, "thinking": {"type": "disabled"}, "speed": "fast" }
]
```

Two rules apply. Overriding `output_config` or `speed` needs the same beta headers as the matching top-level fields. The request, with the entry's overrides merged in, must also be a correctly formatted direct request to that entry's model.